**Keeping external contacts in Zoom Phone through the API**

Five calls cover external contacts in Zoom Phone. Listing them is a GET on `/phone/external_contacts` (`listExternalContacts`), and adding one is a POST on that path (`addExternalContact`). A single contact is addressed by its ID:

```
/phone/external_contacts/{externalContactId}
```

There, GET fetches details (`getAExternalContact`), PATCH updates the contact (`updateExternalContact`) and DELETE removes it (`deleteAExternalContact`). The Zoom plugin's Phone reference in anthropics/knowledge-work-plugins groups all five under the tag External Contacts.